A developer of a real-estate listing writer asks a friendly agent to connect her brokerage to his unreleased app so that it pays for its own Claude usage. The approval page turns her away, and when she returns to his app, it receives `access_denied`. He is puzzled, since she tested another of his apps last month.

His app uses Linked billing, a beta feature of Claude Platform OAuth that bills requests to organizations that link to the app. Until such an app is live, its **Who can link** setting reads **Test users only**, and he can't change it. The approval page refuses anyone missing from the **Test users** list.

Each app keeps its own list, so her place on the earlier app's list doesn't carry over. He needs to add her Claude account's email address to this app's list in the Claude Console.